After fetching each record of an Anthropic staff view, the backend of a costume-rental recommender on Claude Platform fetches it a second time and marks it "checked" if both copies agree. The developer suspects that this only proves the read worked twice.

The records are `anthropic_access` events, which Access Transparency delivers to the Compliance API Activity Feed whenever someone at Anthropic views data that it covers. Reading them takes a Compliance Access Key or an Admin API key that can read the Activity Feed, with the Compliance API on.

Verification is a separate step. Access Transparency events can be verified with the transparency log, so that is where the "checked" mark should come from. The backend then has three distinct jobs: read an event from the Activity Feed, look up its reason in the reason codes, and verify the event itself with the transparency log.